**How a folder named `*` widens access on macOS**

A sandboxed command on macOS can gain write access to a whole subtree by creating a folder literally named `*` in `/work`, or renaming one to `*`, when the configuration holds `allowWrite: ["/work/*"]`. Starting with the next command, the entry is also a path name, and a name opens everything beneath it, more than the pattern alone would. With `allowRead`, the folder's full contents become readable even where a `denyRead` pattern covers them. The README of Anthropic Sandbox Runtime (srt) lists this among the cases not covered.

```json
"allowRead": ["/work/*"]
```